**Auto mode and Gmail actions in Claude**

Auto mode allows Claude to send, reply to, and forward emails through the Gmail connector without asking the user first. Claude still asks when an automated check flags the action as risky or when the user's organization requires approval. That automated check can miss risky actions. A user who wants to approve each email action personally should use Manual instead of Auto mode.